**Why a background hook outlasts its time limit**

A hook in Claude Code can keep running past the limit set in its configuration if it was launched with `"async": true` and is already executing in the background, because no limit is enforced on it there. Hooks that use `asyncRewake`, which can wake an idle session by exiting with code 2, remain subject to their limit. In both cases the setting in question is the hook's `timeout` field.